With the databases swapped, a developer at a bakery-ordering platform wants time to fix stale records in self-hosted Claude Managed Agents before the sandboxes come back.

The restore procedure provides that window. The old server, meaning the release that the backup came from, starts by itself with no sandboxes, so the restored records can be corrected first. On Kubernetes, deploy only the server chart from the old archive's top directory:

```bash
helm upgrade cma-server kubernetes/server/chart --namespace cma-server -f cma-server-values.yaml --wait
```

On Docker Compose, start only the server's service:

```bash
docker compose up --build -d cma-server
```

If the old release is earlier than 0.16.0, use that release's earlier service and command names from this step onward. Starting the sandboxes comes later, and it permanently deletes the `/workspace` files of sessions created since the backup, so copy those files first.